`classic-scopes.md` is a reference file in the OAuth skill of the Zoom plugin, a partner-built Claude plugin kept at `partner-built/zoom-plugin` in Anthropic's knowledge-work-plugins GitHub repository. Its full path is `partner-built/zoom-plugin/skills/oauth/references/classic-scopes.md`. The file lists Zoom's classic OAuth scopes, the named permissions a Zoom app can request, and gives a short description of each one along with the APIs associated with it. It credits https://developers.zoom.us/docs/integrations/oauth-scopes/ as the origin of the list.